Oluwaseun is writing a booking tool for a law office that checks whether a partner is free and then adds the appointment in Zoom. Having seen an account permission that both views and edits, he expects the calendar editing permission to include lookups too.

The classic OAuth scopes reference in the Zoom plugin, from Anthropic's knowledge-work-plugins repository, shows otherwise. `calendar:write` and `calendar:write:admin` list no get, list or freebusy (free or busy time) query APIs. Those appear only under `calendar:read` and `calendar:read:admin`. The account scope he remembered, `account:write:admin`, does list "Get account settings" and "Get locked settings" alongside its update APIs. For his tool, "Query freebusy information for a set of calendars" sits under the read scopes and "Insert a new event to the specified calendar" under the write scopes, so the lists point to one of each.